If you want to check your personal account, usage, and sessions in the Claude for Government web portal, select Switch to user view in the footer; this page is the account view, which the links call the user view. To go back to managing your organization as an owner, choose Switch to admin view, which opens the admin view. Tenant administrators see one more footer link, Switch to tenant view, that leads to the third view, the tenant view.